Pull request review and self-healing were two jobs for which engineers at one large financial institution had begun building agents themselves, while passing along what works. Teams there were modernizing legacy systems as well. Anthropic described this activity on November 9, 2026, in its article on the expansion of Claude Code at JPMorganChase.